**`mcp-publisher status` and the `deleted` status**

`mcp-publisher status` is the command that changes the status of a server in the Model Context Protocol (MCP) Registry, which is currently in preview. Setting the status to `deleted` is how a publisher deletes, or unpublishes, a server:

```bash
mcp-publisher status --status deleted --message "No longer maintained" \
  io.github.my-username/my-server 1.0.0
```

The `deleted` status hides the server from discovery and preserves the historical record. Server metadata is never permanently removed from the MCP Registry.